Marisol runs a small bakery and already uses Claude to plan menus and draft emails. A letter from her landlord has raised a legal question, and she wonders whether she can reach a lawyer from the same place she does the rest of her work.

Rocket Lawyer, a listing in the Claude marketplace at claude.com/marketplace/plugins/rocketlawyer, is meant for this. Its description reads "Attorney access for contract reviews & legal protection." According to the listing, Claude can connect a user directly with Rocket Lawyer's network of attorneys to talk a matter through, whether it is a quick question, a complex situation, or a document that needs a closer look. The listing says there is no need to switch software or start over elsewhere. Marisol opens the page and selects "Add to Claude." A Rocket Lawyer account is required, and it is free to start.